**Claude's summary of my Benchling studies is useful, but sometimes I need the original plots or attachments. How do I get to them?**

Follow the links. When Claude works with your data through the Benchling connector, it provides Benchling notebook URLs in a form like `benchling.com/entry/bfi_ZWJIMRJbt`. Clicking one takes you to Benchling, where you can review the original experiment protocols, attachments, results, and visualizations. That gives you the full context beyond what fits in Claude's summary. To request these URLs explicitly, add a line such as "Link all my notebook entries and sources" to your prompt.